An office manager at a small publishing house keeps a spreadsheet of every add-on that colleagues ask to install. For each one she records who built it, how it is classified and whether anyone has confirmed the builder's identity. An editor has requested Bluesky Posts Skills, a plugin in the Claude marketplace.

The marketplace listing fills all three columns. The maker is Automations.app. The categories are Marketing and Websites. The developer tier, a label shown on the listing, is Verified, which the listing explains this way: "Verified plugins come from developers whose identity Anthropic has verified." For the spreadsheet, this means that Anthropic has verified the identity of the developer, Automations.app. The manager can note the Verified tier as a statement about who the developer is, and file the plugin under its two categories.